Marta built a market-research assistant on the Claude Messages API that looks things up online. To track how often it goes to the web, she wrote a script that searches answers for links and counts them, which says little about the requests actually made.

Each Messages API response has a field for this. `usage.server_tool_use` holds a `ServerToolUsage` object with the number of server tool requests. `web_search_requests` counts web search tool requests, and `web_fetch_requests` counts web fetch tool requests. Each one defaults to 0. The whole `server_tool_use` field can also be null, so Marta's logging has to handle a missing object.

An excerpt of `usage` with illustrative values looks like this:

```json
{
  "server_tool_use": {
    "web_fetch_requests": 1,
    "web_search_requests": 3
  }
}
```

She drops the link-counting script and logs these two numbers for each response.